A growing conversation on the Claude API should not pay to cache its whole history again on each turn. When a multi-turn loop is steady, the accumulated prefix is read from the prompt cache and just the latest turn's additions get stored. The billing rule behind this is that a cache write is charged only for tokens after the highest cache hit, the delta reported as `cache_creation_input_tokens`.